**Q: We keep improving an internal plugin, and I'd like our Go release script to add a new version of it and then print the version history. Does the Anthropic SDK cover that?**

A: Yes, through `client.Organization.Plugins.Versions` in the Anthropic Go SDK (anthropic-sdk-go). `New` creates a version from the plugin ID and an `anthropic.OrganizationPluginVersionNewParams` body. It sends POST /v1/organizations/plugins/{plugin_id}/versions and returns `*anthropic.PluginVersion`. For the history, `List` sends GET to that same path. It takes the plugin ID and an `anthropic.OrganizationPluginVersionListParams` query, and returns the cursor-paginated `*pagination.PageCursor[anthropic.PluginVersion]`. In both methods the string argument is the plugin ID.

```go
// body: anthropic.OrganizationPluginVersionNewParams
v, err := client.Organization.Plugins.Versions.New(ctx, pluginID, body)

versions, err := client.Organization.Plugins.Versions.List(ctx, pluginID,
	anthropic.OrganizationPluginVersionListParams{})
```